**Limiting results to particular organizations**

Restricting activity, chats and messages, or remote sessions to chosen organizations in the Claude Compliance API does not require converting identifiers first. A bare UUID from the organization list works, and so does an ID beginning with `org_`. Either goes into the `organization_ids[]` filter. Local sessions cannot be narrowed this way, because their list endpoint has no filter for organization.